Publishing for review is the step that a Signing in with Claude app goes through before any Claude user can use it. Earlier, the developer sets up the OAuth app, the product's registration with Anthropic, for sign-in. People can then sign up from the developer's connector or sign in from the developer's product. Signing in with Claude, which lets users register and log in with their Claude account, runs on Claude Platform OAuth, a beta service that might not suit production use.